Consider two requests for a Claude Managed Agents (beta) agent. One says "build a general assistant that can help with anything." The other says "build an agent that looks up current information online." The first is open-ended and states no need for the web, so its web tools remain off and the user is told how to turn them on. The second describes a job that needs the web, which is the only case for setting `enabled` to true on the agent toolset's `web_search` or `web_fetch` tool.